An admin on a Team or Enterprise plan who wants to decide once, for everyone, whether Cowork's OpenTelemetry collector receives prompt text, responses or tool inputs opens **Organization settings > Data and privacy** and finds the Cowork item under **Monitoring**. The checkboxes there are called **Content capture**: tick one per kind of content, then save. An Owner can do this, as can any role allowed to change **Data and privacy** settings. If no such checkboxes show, they aren't available to that organization yet, and content is chosen on each device through the managed configuration key `otlpContentCapture`.